For a terminal tool that settles shared-house utility bills, a Go developer wants Claude's working shown on labelled lines and the final split printed plainly underneath. The question is how to tell the two apart in the response from Claude Opus 5.6.

A response produced with thinking holds two kinds of content block. The `anthropic.ThinkingBlock` items, carrying the reasoning, come first, and the final `anthropic.TextBlock` follows them. A type switch in the Anthropic Go SDK prints both in that order:

```go
for _, block := range resp.Content {
    switch b := block.AsAny().(type) {
    case anthropic.ThinkingBlock:
        fmt.Println("[thinking]", b.Thinking)
    case anthropic.TextBlock:
        fmt.Println(b.Text)
    }
}
```

On Claude Opus 5.6 the thinking text is empty by default. The request fills it by sending adaptive thinking with `Display: anthropic.ThinkingConfigAdaptiveDisplaySummarized` in its `anthropic.ThinkingConfigAdaptiveParam`.